**Q: I've got the Claude for Outlook pane pinned, so I figure I can ask about one message and go read other mail while it works. It stays locked on the first email, right?**

Not necessarily. Pinning the pane with the pin icon at its top keeps Claude for Outlook open and running as you move around, but it does not tie Claude to the message you started from. While it works, Claude may act on whichever email you switch to. So when your request concerns a single email, either stay on that email until Claude is done, or check afterward that the result refers to the email you intended.